# How to post Claude Agent SDK notifications to Slack (TypeScript)

In the Claude Agent SDK, a hook is a callback that runs when an agent event occurs. The `Notification` event delivers system notifications, each with a human-readable `message`. To forward them, create a Slack incoming webhook URL by adding an app to your workspace and enabling incoming webhooks, then register a callback with no matcher:

```typescript
import { query, HookCallback, NotificationHookInput } from "@anthropic-ai/claude-agent-sdk";

const notificationHandler: HookCallback = async (input, toolUseID, { signal }) => {
  const notification = input as NotificationHookInput;
  try {
    await fetch("https://hooks.slack.com/services/YOUR/WEBHOOK/URL", {
      method: "POST",
      headers: { "Content-Type": "application/json" },
      body: JSON.stringify({ text: `Agent status: ${notification.message}` }),
      signal
    });
  } catch (error) {
    if (error instanceof Error && error.name === "AbortError") {
      console.log("Notification cancelled");
    } else {
      console.error("Failed to send notification:", error);
    }
  }
  return {};
};

for await (const message of query({
  prompt: "Analyze this codebase",
  options: { hooks: { Notification: [{ hooks: [notificationHandler] }] } }
})) {
  console.log(message);
}
```

Each event produces a post that begins `Agent status:` in whichever channel the webhook targets.

Three details deserve attention:

1. The `signal` comes from the callback's third argument and is an `AbortSignal`. Handing it to `fetch` cancels the request if the hook times out, and the `AbortError` branch keeps that cancellation apart from real failures.
2. The return value is `{}` because `Notification` hooks don't modify agent behavior.
3. A slow Slack request doesn't halt the agent. When a `Notification` callback times out, Claude Code logs the failure and continues.

SDK sessions run this hook for `permission_prompt` (TypeScript Agent SDK v0.3.233 or later), `elicitation_complete`, `elicitation_response` and `plugin_notification`. Types such as `idle_prompt` come from interactive UI that SDK sessions don't run.